**`prompt.autocomplete` and `agent.spawn` for mods**

`prompt.autocomplete` is an event that Claude Code 2.1.292 added on October 6, 2026. A mod, which is an extension that hooks Claude Code events, hooks it to add its own rows to the prompt box's autocomplete list. The same version extended the `agent.spawn` mod hook to include workflow agents, each with its run and index, so that a mod can refuse them.